# Worked Example: A Parental Leave Policy

Suppose a company with employees in California and New York runs `/policy-drafting` on the topic 'parental leave', using the employment-legal plugin from Anthropic's anthropics/claude-for-legal repository.

**Scoping.** The skill has Claude settle three things first: the policy's subject, the reason it is needed now and the people it covers. Here the subject is parental leave. The reason could be a legal requirement, an incident, growth or a noticed gap, and we assume growth. Coverage could be all employees, certain roles or certain locations, and we assume all employees.

**Variance.** Parental leave appears on the skill's list of topics that differ by jurisdiction, because state programs, CA PFL and NY PFL among them, sit on top of FMLA. Had the topic been paid leave, the skill would instead point to mandates in CA, NY, CO, WA and other states, which differ in accrual rates, uses and carryover.

**Core policy.** Claude writes one text that applies everywhere, in five parts: a one-sentence Purpose, a Scope, The rule, a Process for requests and approvals, and Questions, which says whom to ask. Employees should be able to follow it without a lawyer, so "heretofore," "notwithstanding" and nested exceptions are avoided.

**Supplements.** Each state where the rule differs gets its own supplement in this format:

```markdown
### [State] Supplement

Employees working in [State] are subject to the following in addition to / instead of the core policy:

- [Specific difference]
- [Cite the state law if helpful]
```

The California and New York supplements would carry only the differences and would not restate the core text.